# Worked example: running `/comps` on a software company

Suppose an analyst has installed the financial-analysis plugin from Anthropic's anthropics/financial-services repository and wants a comparable company analysis of a software business. The `/comps` command directs Claude through the following sequence.

**Step 1, gather company information.** The analyst types `/comps` with no argument. Because neither a company name nor a ticker was given, the command tells Claude to ask which company the analyst would like to analyze.

**Step 2, load the skill.** Claude uses `skill: "comps-analysis"` and begins by clarifying purpose. It asks whether the key question is valuation, efficiency or growth comparison; whether the audience is an investment committee (IC), a board or someone needing a quick reference; and whether the analyst prefers a particular format or template. In this example the answers are valuation, IC and no template.

Peer selection comes next. The command calls for 4-6 truly comparable companies that have a similar business model, fall in a similar scale or market cap range, belong to the same industry or sector, and are geographically comparable.

For data, Claude is told to prioritize MCP (Model Context Protocol) sources if they are available. It collects Revenue, Growth, Gross Margin, EBITDA (earnings before interest, taxes, depreciation and amortization) and EBITDA Margin on the operating side, and Market Cap, Enterprise Value (EV), EV/Revenue, EV/EBITDA and P/E (price to earnings) on the valuation side. Since the target is Software/SaaS, the industry additions are ARR (annual recurring revenue), Net Dollar Retention and Rule of 40. A retailer would have received same-store sales and inventory turns, and a financial company ROE (return on equity), ROA (return on assets) and Efficiency Ratio.

**Steps 3 and 4.** Claude creates the Excel output and then delivers it.